**Q: Older reviewers were noisy, so our template says "only report high-severity issues." Keep that line for Claude Opus 5?**

Take it out of the review prompt. Claude Opus 5 might follow that instruction literally and report less, and "be conservative" carries the same risk. The noise concern also weighs less with this model, because its additional findings are mostly real issues rather than false positives.

A better arrangement splits the work in two. In the first step, ask Claude Opus 5 to report everything it finds in the code. In a second, separate pass, filter that list down to what you want developers to see, for example by applying your severity bar there. The filter then operates on a full set of findings.